A fleet manager at a publishing house switched off usage analytics for every Claude Desktop install. Later he learns that an editor picked Claude.ai on the sign-in screen, and he asks whether the block still covers that laptop.

It does not. The key he set, `disableNonessentialTelemetry` ("Block nonessential telemetry"), is part of the managed configuration for Claude Desktop on 3P (third-party deployments), and it applies only while the app runs in third-party mode. A user who chooses Claude.ai at sign-in can leave that mode, and outside it the key has no effect.

The setting for preventing this is a separate key, `deploymentMode`. An administrator who wants the analytics block to hold on every device should configure `deploymentMode` alongside `disableNonessentialTelemetry`, so that users stay in third-party mode.